All ports, all methods, and all paths of a host are matched when a Claude Tag rule refuses that host with default settings. Coverage still has gaps: Claude's fetch tool can open a page without being stopped, so review the requests that domain entries leave uncovered first. The rule is a block domain entry, added to a Bundle in the Python SDK through the beta Claude Tag API (available only to Claude Enterprise organizations):

```python
client = anthropic.Anthropic()

domain = client.beta.organization.claude_tag.bundles.domains.create(
    "capp_011CZkZjLP1cWxj5EtMmdgbq",
    match={"hosts": ["files.example.com"]},
    action={"type": "block"},
)

print(domain.id)
```